A wealth advisor is rolling forward a market outlook for clients. He has corrected the headlines and the big callouts, yet he suspects old figures are sitting somewhere he hasn't looked.

When Claude updates a presentation with the deck-refresh skill, from the pitch-agent plugin in Anthropic's anthropics/financial-services repository, it works from a list of places where numbers hide:

- Text boxes, the obvious place
- Table cells
- Chart data labels and axis labels
- Chart source data, meaning the numbers driving the bars and not just the labels on them
- Footnotes, source lines and small print
- Speaker notes, if the user cares about those

The skill has Claude read every slide in Phase 2 and find every instance of each old value across these locations. Speaker notes are the one conditional item: they count only if the advisor cares about them.